**Q: In the ffmpeg commands for Zoom raw video, I assumed `yuv420p` was the container type of the file. Is that correct?**

No. A raw capture from the Zoom Meeting SDK for Windows has no container at all, and `yuv420p` is a pixel format. The zoom-meeting-sdk-windows skill, part of the partner-built Zoom plugin in anthropics/knowledge-work-plugins, explains three ffmpeg/ffplay flags for raw video:

- `-video_size WxH` sets the frame dimensions, for example 1280x720.
- `-pixel_format yuv420p` selects the I420/YUV420 planar format.
- `-f rawvideo` declares raw video input with no container.

The skill's playback command uses all three together:

```cmd
ffplay -video_size 1280x720 -pixel_format yuv420p -f rawvideo output.yuv
```